An IT administrator at a design agency pushed a policy to every laptop through Jamf and confirmed that it worked in the terminal. Then a developer started a Claude Code session in the cloud, and the restrictions seemed to be missing.

The cause is where the session runs. A Claude Code cloud session in an Anthropic-hosted environment reads neither a device's MDM (mobile device management) profile nor its `managed-settings.json` file. Those are endpoint-managed settings, meaning the policy is stored on the developer's device. For Anthropic-hosted cloud sessions, the policy has to come from server-managed settings, which Claude Code fetches instead of reading from the device. The administrator should deliver the policy that way, in the claude.ai admin console, so that these cloud sessions receive it.